`CLAUDE_REMOTE_CONTROL_SESSION_NAME_PREFIX` sets the prefix that Claude Code uses when it auto-generates a Remote Control session name, which happens when no explicit name is provided. The default prefix is your machine's hostname, giving names like `myhost-graceful-unicorn`. For a single invocation, the `--remote-control-session-name-prefix` CLI flag sets the same value.

```bash
export CLAUDE_REMOTE_CONTROL_SESSION_NAME_PREFIX="work-laptop"
claude
```